**Our Windows PCs keep connecting to old servers with Claude Desktop's own SSH client. How do I get those hosts onto OpenSSH?**

Set the `sshTransport` setting, which chooses the client for Claude Desktop's SSH remote sessions, to `system-openssh`. The Windows device needs a usable OpenSSH client for this to work. While the key is unset or `auto`, a host that the device has reached only with the built-in client stays on that client, which explains what you see.

The setting doesn't have to stay forever. As soon as one connection succeeds with `system-openssh`, earlier use stops holding any host on the built-in client, and that remains true if you remove the setting afterwards.